**Question: Reviewing a teammate's pull request. She calls `client.files.upload()` in Anthropic's Python SDK without setting any beta header. Shouldn't I flag that?**

No, her code is correct. The Claude Files API, which stores uploads for reference by `file_id` in Messages API requests, is out of beta. The current way to use it from Python is `client.files` with no beta header:

```python
import anthropic
from pathlib import Path

client = anthropic.Anthropic()
uploaded = client.files.upload(file=Path("report.pdf"))
```

The thing to check in review is the pinned SDK version, because this usage needs version 0.124.0 or later. If other parts of your codebase still send the `files-api-2025-04-14` beta header, that older code can be moved off it.